**Q: New to Claude here! My app lets users switch models, and I want to check prompt size before sending. Is there some way to ask the API how much each model can take?**

Yes, that's a job for the Claude Models API, which lets you query token limits and model capabilities programmatically. Call the List Models endpoint (the `models/list` method). For every available model, the response includes three fields you'll care about:

- `max_input_tokens` and `max_tokens`, which carry the model's token limits
- `capabilities`, an object describing what the model supports

The `capabilities` object has entries such as `server_tools`, `async_tools` and `thinking.types.disabled`, so the same call can also inform which features your interface offers for the selected model. The API reference lists the endpoint's parameters and full response.